**`expectedName`: moving a plugin marketplace in Claude Desktop on 3P**

`expectedName` is the setting on an `allowedPluginMarketplaces` entry that lets a plugin marketplace (a `marketplace.json` catalog of Claude plugins) move to a new source without uninstalling users' plugins. It applies when the new source contains the same marketplace.

1. Bring every device to Claude Desktop 3.6556.1 or later.
2. Keep the marketplace `name` and the plugin names in the new `marketplace.json` identical to the old ones.
3. In a single configuration change, delete the old entry and add the new one with `expectedName` set to that `name`, matching its letter case.

Leave `expectedName` set afterward.